**Value forms for `filter[]` on List User Activity**

The `filter[]` dimensions of the Claude API's List User Activity endpoint (Claude Enterprise) each expect a particular id form. `project_id` takes a tagged project id (`claude_proj_...`), and `user_id` takes a tagged user id (`user_...`). `rbac_group_id` takes the tagged id (`rbac_group_...`, as emitted in responses and by the spend-limits API) or a bare group UUID. A group filter uses time-of-usage attribution, meaning it matches users who held the group at any point during each covered UTC day.

```http
GET /v1/organizations/analytics/users?filter[]=rbac_group_id:rbac_group_...
```